A personal key is the type of Claude Developer API key that acts as the person who created it. You get one from the **Create key** dialog in the Claude Console by opening **Linked account**, the setting for who the key acts as, and selecting your own name. The Console labels that entry **(you)**. The same setting offers two other choices: a service account, which only organization admins can pick, and **Not linked**, a legacy option not meant for new integrations.